A yes-or-no moderation decision from Claude needs to come back in a form that code can parse as JSON. Anthropic's Python example therefore tells Claude to respond with ONLY a JSON object, and its last line is:

```text
Do not include markdown formatting or code fences in your response.
```

Whether the message should be moderated is reported as a Boolean under `"violation"`. The unsafe categories that were breached are listed under `"categories"`. A written reason, to be included only if a violation exists, goes in the optional `"explanation"` field.